The build for a board-game rules assistant breaks on its first live call. A teammate copied the model name from a slide deck, and the Claude API replies with HTTP 404 `not_found_error`. The developer starts guessing at spellings, swapping dots and dashes.

Guessing is unnecessary. The `model` parameter should hold an exact model ID taken from the models documentation, and an alias such as `claude-opus-5-6` is also accepted. A correctly spelled ID still returns 404 when the model is retired or is not available to the organization, so spelling alone does not settle the matter. This call shows which models the organization can use:

```text
GET /v1/models
```

The developer picks a model from that result and puts its ID in the configuration. If the 404 persists, an invalid API endpoint is the other cause to check.